**`CLAUDE_CODE_DISABLE_SHIP`**

`CLAUDE_CODE_DISABLE_SHIP` is an environment variable that turns off both of Claude Code's built-in commands `/ship` and `/steward`. It works in Claude Code v2.1.331 or later, and it's one way to keep your own skill or command with either name. Set it through an `env` entry in settings, then restart Claude Code:

```json
{
  "env": {
    "CLAUDE_CODE_DISABLE_SHIP": "1"
  }
}
```